A user turn should be the closing entry of `messages` whenever a Messages API request goes to Claude Haiku 5.5. Integrations written for Claude Haiku 4.5 or older Haiku models may break this rule by appending the beginning of an assistant reply for the model to carry on. That technique is called assistant prefill, and migrating code replaces it by ending the list with a user turn.